**Q: Claude Desktop, 3P deployment, `inferenceVertexWorkforceOidc`. Our IdP rejects `offline_access`. Fix?**

Enable the `omitOfflineAccess` subfield. Claude Desktop v1.17377.1 (2026-06-30) added it as an optional subfield of the `inferenceVertexWorkforceOidc` configuration for third-party (3P) deployments, intended for exactly this case: an identity provider that rejects the `offline_access` scope. It comes with a trade-off for your users. With `omitOfflineAccess` enabled, the app prompted for sign-in each time the identity provider token expired, instead of refreshing silently. Because the subfield is optional, a deployment whose identity provider accepts `offline_access` has no reason to turn it on.